A developer's podcast-editing assistant, built on the TypeScript Agent SDK, loads a plugin from `./my-plugin` at startup without trouble. He now wants to load a second plugin while the conversation is already running and plans to reuse the same short folder style.

In `SdkPluginConfig`, the object that describes a plugin to load, `path` is the plugin directory. The rule depends on timing. At session start, a relative path is fine and resolves against the `cwd` option:

```typescript
{ type: "local", path: "./my-plugin" }
```

When the plugin is loaded mid-session with `addPlugins`, the path must be absolute:

```typescript
{ type: "local", path: "/absolute/path/to/plugin" }
```

He builds the full directory path before calling `addPlugins`. In both cases `type` stays `'local'`, the only plugin type currently supported.